Tomasz maintains a JavaScript backend for a language school. He has been asked to add transcripts of recorded lessons, and he wonders whether his own server can sit between the school's web app and Zoom's service, passing requests along.

It can. The Zoom plugin for Claude, in the anthropics/knowledge-work-plugins repository, has a Scribe skill with a "Samples Validation" reference. According to that reference, Zoom's official scribe-quickstart repository confirms that a Node/Express proxy architecture is a valid implementation model for Zoom Scribe. A proxy here is a server of his own that receives the app's requests and forwards them to Scribe.

Tomasz can build that layer with Node and Express and use https://github.com/zoom/scribe-quickstart/ as a working example. The same reference describes the quickstart as an app demo, so it supports the architecture without being a complete production reference.